Someone running Claude Code on Bedrock, Vertex or Foundry, or with telemetry disabled, saw the MCP defaults shift with release 2.1.274 (September 17, 2026). Those installs moved to the v2 MCP client and to MCP 2026-07-28 negotiation with direct HTTP servers, which was already the default for other installs. The release named two ways to opt out:

```
MCP_SDK_GENERATION=v1
```

or

```
MCP_PROTOCOL_NEGOTIATION=legacy
```